`max_tokens` on the Claude API advisor tool definition (beta) is an optional field that bounds the advisor model's total output for each call. The advisor is the higher-intelligence model that the request's executor model consults for planning. Thinking and text both count toward the bound, and the bound applies per advisor call. The value below is an example:

```json
{
  "type": "advisor_20260301",
  "name": "advisor",
  "model": "claude-opus-5-6",
  "max_tokens": 2048
}
```